# Comparing the two 503 errors of Anthropic's Connector Request Blocks

In Anthropic's beta organization API, a Connector Request Block stops one directory connector for an organization and is identified by the connector's `directory_connector_id` under `/v1/organizations/connector_request_blocks`. Two error codes are documented for these blocks. Both carry HTTP status 503, and both mean part of the work succeeded while the step involving the block did not.

| | `block_not_recorded` | `block_not_removed` |
|---|---|---|
| HTTP status | 503 | 503 |
| Details type | `BetaBlockNotRecordedErrorDetails` | `BetaBlockNotRemovedErrorDetails` |
| What already happened | The members waiting on the connector were denied. | The connector was enabled and the Connector Request approved. |
| What failed | The block could not be recorded. | The block could not be removed. |
| How to finish | Repeat the request. | Repeat the request, or delete the block. |

The codes point in opposite directions. With `block_not_recorded`, the waiting members have been turned down but no block has been recorded for the connector. With `block_not_removed`, the connector has been approved and enabled while its block remains.

Their remedies differ in one respect. A repeated request is the documented way to finish after `block_not_recorded`, whereas `block_not_removed` has a second option of deleting the block directly. Each details object holds an `error_code` field whose value matches the code, either `"block_not_recorded"` or `"block_not_removed"`.

To look at the block for the affected connector, the Get Connector Request Block endpoint retrieves the organization's block for that single directory connector:

```
GET /v1/organizations/connector_request_blocks/{directory_connector_id}
```